**Q: I think I have to connect to the event stream before I send the user's message in Claude Managed Agents, or I miss events. Correct?**

Correct. A Claude Managed Agents event stream only delivers events emitted after it attaches, so a client that sends first and attaches second will not get the events emitted in between on that stream. Open the stream, then send. The assistant-ui quickstart in anthropics/claude-quickstarts (`managed-agents/assistant-ui`) follows this order: the browser opens `/api/sessions/[id]/stream` before it posts a message. It then keeps that one connection, the tail, open across turns and across the pause while a tool approval waits. The file `session-controller.ts` enforces the order, and the quickstart's setup guide says not to move the send in front of the attach.